Finding out whether an edit helped a Claude prompt requires a score from before the edit and a score from after it. With a baseline number in hand, the developer revises the prompt and sends it through the full process once more: merging it with the dataset questions, collecting Claude's responses and grading them. This revise-and-rerun stage closes the five-step prompt evaluation workflow and is named Change Prompt and Repeat.